To cut off a model response right away on Claude Models on Google Cloud (Anthropic managed), act on the session itself, since revoking Google Cloud access leaves a running Claude Managed Agents (beta) session going. Expect that a tool call in progress may finish before the stop takes hold. Messages the agent sent and changes it made remain in place, and open workflow runs are not ended. The event that delivers this stop is `user.interrupt`, sent alone with nothing else attached.